`/effort` sets the effort level in Claude Code, which governs how much reasoning the model applies. The full form is `/effort [level|auto|status|ultracode [on|off]]`. Accepted levels run from `low` to `xhigh`, plus `max` and `auto`, and `/effort status` prints the current level. `max` is session-only. The command works in non-interactive mode (`-p`) on v2.1.205 or later.

```
/effort xhigh
/effort status
```